When a Claude Tag Bundle needs a new credential, the call is a POST to `/v1/organizations/claude_tag/bundles/{bundle_id}/credentials`. A stored credential has not been tested, since the secret is not tried against the service. The secret also cannot be read back, because no response includes it. This operation in Anthropic's beta organization API is named Create Bundle Credential.